A plan lives in a document only Priya can open, the shipped code lives in the team's GitHub, and she wants the two compared. This is Anthropic's illustrative example, from September 24, 2026, for personal connectors in Claude Tag (beta), its product for adding Claude to a Slack channel.

In #checkout-migration, a channel connected to GitHub, Priya asks: "@Claude check my Google Drive doc 'Checkout migration, Q3' against what we've shipped. What's still open?"

Claude reads the merged pull requests through the channel's shared GitHub connector. Previously it would have stopped at the doc. Now it reads the doc through Priya's personal Google Drive connector, separately from the channel's work, and posts what shipped and what's left. One request thus combines a shared connector with a personal one. Because her plan isn't sensitive, Priya uses auto mode, and Claude screens the comparison before it posts.